**A client's numbers jumped and I need to know which campaigns are behind it. Can the Whatagraph Marketing plugin tell me what's different in the accounts?**

That is the job of account-changes, one of the items in the Whatagraph Marketing plugin for Claude. It shows what changed in the ad accounts at several levels: campaigns, ad sets, ad groups and individual ads that started, stopped, or moved their spend sharply. The results are organized by client and ranked by how much spend is at stake, so the changes involving the most money come first. A newly launched ad group and a campaign that stopped would both be the kind of thing it reports.